**`get_custom_budget` in the Programmatic Tool Calling cookbook**

`get_custom_budget` is a tool in the mock expense API of the November 2025 Claude Cookbook example on Programmatic Tool Calling (PTC), the Claude API feature that lets Claude's code call tools. It checks whether an employee has a custom travel budget exception and takes a single input, such as `{"user_id": "ENG003"}`. The Python written by `claude-sonnet-4-6` parsed each result, read `travel_budget`, and compared it with the employee's travel total inside the code execution environment.

```python
budget_info = json.loads(budget_results[i])
actual_budget = budget_info['travel_budget']
travel_total = exceeded_amounts[emp_id]['travel_total']
```